Rule R2 of the `k12-lesson-differentiation` science reference, in the anthropics/k12-teacher-skills repository, holds that reducing cognitive scope for below-level students is not differentiation. It names three such reductions: removing a dimension, replacing investigation with a reading, and simplifying the phenomenon. The rule also requires that engagement be preserved at the Below tier. Claude is told not to give the At and Above tiers interesting open-ended investigations while the Below tier gets a structured worksheet.